**Why an older model could remain after the December 2026 update**

Some third-party deployments of Claude Desktop still got older models under the short model names after updating to v19.39161.7 on 2026-12-21. That was expected on Bedrock Mantle while it lacks Opus 5.6 and Sonnet 5.6, and on Amazon Bedrock in Europe, Japan and Australia where AWS offers those two only as `global.`. Outside those exceptions, across all providers and most gateways, the release made Opus 5.6 the meaning of `opus` and Sonnet 5.6 the meaning of `sonnet`.